Biomedical researchers who want to hand off multi-step work, whether reviewing literature, running bioinformatics analysis or drafting a protocol for a wet-lab experiment, are the intended users of an agent created by researchers at Stanford. That agent, called Biomni, runs on Anthropic's Claude Platform. In Anthropic's customer case study it appears as a small organization located in North America, categorized under life sciences and beneficial deployments.